No public key endpoint on an isolated cluster? Pasting the cluster's JWKS document, the set of public keys that verify its signed tokens, covers the air-gapped case. Other OIDC-capable providers meet the same need with a JWKS endpoint that Anthropic can reach. Either way, the workload has to be able to get an identity token from its provider, and whoever does the configuration needs the admin role in the Anthropic organization. With those conditions met, you can set up Workload Identity Federation for the Claude API.